Defining tools, resources and prompts with MCP, accessing resources, working with prompts in the client and implementing a client are all taught in one part of a Claude Academy course. That part also has lessons on MCP clients, project setup and the server inspector. MCP is short for Model Context Protocol, which is the name of this module in "Claude with Amazon Bedrock".